`antwork-analytics` is a skill in the Antwork plugin for Claude, intended for users who want to understand how their social content is performing through Antwork. Its described uses include pulling engagement metrics, ranking top posts, spotting per-platform trends and comparing time periods.